**The one Helm case where rerunning tunnel setup means uninstalling**

Reinstalling the chart is how setup runs again when the very first Helm install of a Claude Enterprise MCP tunnel failed. In every other Helm case the release stays installed, so check the condition first: `helm history mcp-tunnel -n mcp-tunnel` must list a failed revision 1 and nothing else. The `mcp-tunnel` Secret has to be preserved, and the command that clears the failed release leaves it in place:

```bash
helm uninstall mcp-tunnel -n mcp-tunnel
```